**Q: Our agent runs on the TypeScript Agent SDK and searches a huge repo. A Grep call came back with only a few hits and no failure. Can I assume that's everything?**

Check `timedOut` before assuming so. It is an optional boolean on `GrepOutput`, the result that the `Grep` tool returns. When it is `true`, the search stopped early and the results may be incomplete, so a short list doesn't prove that the repository has no other matches.

The `timedOut` field requires Claude Code v2.1.317 or later, which means its absence on an earlier version tells you nothing about completeness.

```typescript
function warnIfPartial(out: { timedOut?: boolean }) {
  if (out.timedOut === true) {
    console.log("Search stopped early; results may be incomplete.");
  }
}
```